**Q: I inherited an Automation Anywhere Process with no documentation at all. My guess is that the Automation Anywhere Code plugin needs the original design document before it can describe what the thing does. Is that so?**

A: No, it doesn't need one. The plugin's `explain` skill works from the saved code alone, according to its listing in the Claude marketplace. It explains an Automation Anywhere Process, together with everything that Process calls, and delivers the explanation as a full Process Design Document in markdown. The document includes the process flow and every decision. An undocumented Process like yours can therefore be written up from its saved code.